**Bundle Domain: the request body that adds one**

Bundle Domain is the name that the Claude Tag API reference and error messages give to a domain entry in a Bundle. In this beta API for Claude Enterprise organizations, a request that adds one has two required object fields. `match` selects requests (C# and Go: `Match`; Rust: `request_match`). `action` (C# and Go: `Action`) is `{"type": "allow"}` for an allow entry or `{"type": "block"}` for a block entry.

```json
{
  "match": {"hosts": ["example.com"]},
  "action": {"type": "allow"}
}
```